**Q: I'm halfway through building a checkout form with Claude Code and I'm nearly at the context limit. Should I wipe the session or is there a better move?**

Choose `/compact` here, not `/clear`. The rule of thumb in Claude Code is to compact when you are working on a specific feature, are running up against the limit of the context window (Claude's finite working memory), and need to continue. Compaction summarizes important details and removes unnecessary tool call results, so you gain space while the context stays relevant to the checkout form.

Running `/clear` would remove everything, leaving Claude with no memory of the work in progress. Keep in mind that compaction can lose details along the way.